Somewhere in a car-wash chain's membership system, a forgotten scheduled task might still read the old ownerless secret. The developer has deployed its successor everywhere he knows of, and he wants a way back in case he missed a spot.

Claude Platform's order for retiring a legacy workspace key gives him one. On the API keys page in the Claude Console (`platform.claude.com/keys/api-keys`), he first disables the workspace key. Next he confirms that requests still succeed. Only after that does he delete it.

The sequence works because **Disable** can be undone with **Re-enable**, while **Delete** is permanent. One exception limits the way back: a key can't be re-enabled while **Allow creating new API keys** is turned off. In the Admin API, the disabled key's `status` reads `"inactive"`, and once deleted it still appears in List API Keys with `status: "archived"`.